Wen is configuring an `mcp_tool` hook in Claude Code and has to fill in its `server` field. The server he wants came with the plugin `my-plugin`, whose configuration lists it under the key `database-tools`. He is unsure whether to type that key or something derived from the tool's long identifier.

Neither is the registered name. A plugin-bundled MCP (Model Context Protocol) server registers under the scoped name `plugin:<plugin-name>:<server-name>`, with colons between the parts. Wen's `server` field takes:

```
plugin:my-plugin:database-tools
```

That scoped name goes wherever Claude Code expects a configured server name. It identifies the server, and it differs from the callable name of a tool, such as `mcp__plugin_my-plugin_database-tools__query`. The callable name is used in permission rules, hook matchers, a skill's `allowed-tools` list and a subagent's `tools` field.